# Claude Tag Bundle Domains: an overview

In the beta organization part of the Claude API, a group of endpoints called Bundle Domains manages the hosts that a Claude Tag Bundle allows or blocks. A Bundle is addressed by its `bundle_id`, and each Bundle Domain inside it by a `domain_id`. All five operations (List, Create, Get, Update and Delete) sit under one path:

```
/v1/organizations/claude_tag/bundles/{bundle_id}/domains
```

Two types express what a Bundle Domain means. The first, `BetaClaudeTagBundleDomainMatch`, defines its reach: a Bundle Domain covers the requests that fit every field of the match, so a request that misses one field falls outside it. Two related objects, `BetaClaudeTagBundleDomainMatchParam` and `BetaClaudeTagBundleDomainMatchUpdate`, specify the requests to cover, and in the update object any field left out is unchanged.

The second type, `BetaClaudeTagBundleDomainAction`, states what happens to the covered requests. It takes one of two shapes. `BetaClaudeTagBundleDomainAllow`, with `type: "allow"`, lets the requests through, and `BetaClaudeTagBundleDomainBlock`, with `type: "block"`, refuses them. More action types can be added.

Two read operations expose these records. List Bundle Domains returns the hosts that the Bundle allows or blocks, with the newest first by `created_at`. Get Bundle Domain fetches one record by its identifier:

```
GET /v1/organizations/claude_tag/bundles/{bundle_id}/domains
GET /v1/organizations/claude_tag/bundles/{bundle_id}/domains/{domain_id}
```